At what point in a PHP script should OpenTelemetry be set up so that Claude API requests get traced? The answer is before the earliest request you want a span for. Picture a command-line job that makes ten calls through the Anthropic PHP SDK, all of which should show up in a trace: the setup goes above call number one. What gets set up is a tracer provider, the OpenTelemetry object that tracing with the Anthropic PHP SDK requires, and it has to be registered by the time that first traced call is made.